Lawyers in private practice, from solo practitioners to small and large firms, handle many clients and matters, and what is known about one must not leak into work on another. Anthropic's claude-for-legal repository on GitHub handles this by giving each client or engagement its own matter workspace, isolated from the rest. The component that manages those workspaces is a thin layer of file management: the `matter-workspace` skill in the commercial-legal (Commercial Counsel) plugin.